An admin at a veterinary clinic chain is halfway through linking the company's OAuth server so that Claude in Slack can call the scheduling API. The dialog asks about a bundle, and she isn't sure whether she should have prepared one first.

She doesn't need one in advance. In Claude Tag's federated agent access, where Claude presents a short-lived signed token to a company's systems, each connect dialog puts the new connection in a bundle that the admin either chooses or creates in that same dialog. This holds for a gateway, an AWS role, a Google Cloud identity and an authorization server like hers.

The bundle matters because a connection applies wherever its bundle applies. After connecting the system, she chooses where the connection applies. If she created the bundle in the dialog, it applies nowhere until she chooses places for it.